**Question:** My script dies when I call Claude's `ant` CLI with `--profile staging`. I suspect I misremembered the name. Can the CLI tell me what names exist on this machine?

**Answer:** Yes. This command lists the `ant` CLI's profiles:

```bash
ant profile list
```

A profile is a named slot that holds a sign-in and its settings, and the list lets you compare the real names against the one in your script. A wrong name would explain the failure: with the latest version of `ant`, API requests fail if `--profile` names a profile that doesn't exist, unless you pipe a key or token to the command. If the profile was never created, `ant auth login --profile staging` creates it during sign-in and also makes it the active profile.